For a recap of what has happened lately in a Slack channel, the partner-built Slack plugin in the GitHub repository anthropics/knowledge-work-plugins offers a dedicated command. The user supplies a channel name, which the command receives as `$ARGUMENTS`, and any leading `#` is stripped from that name. The command's stated description is "Summarize recent activity in a Slack channel". It is called `summarize-channel` and is defined at `partner-built/slack/commands/summarize-channel.md`.